**Q: Hi! I've pasted all three parts of the async tools tutorial program for Claude Managed Agents into one Python file. Before I hit enter, what should show up in my terminal?**

Expect the agent's messages first and a status line last. The program asks the tutorial's release agent (`claude-opus-5-6`) to deploy `main` to staging, then requests a release note while the `deploy` custom tool runs in the background. It prints the text of every `agent.message` event, and those messages usually include two things: the draft of the note and how the deploy turned out. "Usually" is deliberate, as a run isn't guaranteed to contain both.

After the messages comes one line that starts with `Session idle:`, for example:

```text
Session idle: end_turn
```

Managed Agents is a beta feature (`managed-agents-2026-04-01`).